**`claude plugin validate` on a plugin inside a marketplace**

Pointed at a plugin directory, `claude plugin validate` checks that the Claude Code plugin is valid where it sits. Run it right after copying the plugin into a marketplace directory, the folder whose `.claude-plugin/marketplace.json` will list it:

```bash
claude plugin validate ./my-marketplace/plugins/my-first-plugin
```

A valid plugin produces output whose last line is `✔ Validation passed`. With that result in hand, any error that appears later concerns the marketplace and not the plugin.